The engineering manager of a laundry-pickup app has to write a one-page release policy for the instruction folders behind its Claude scheduling agent. Her draft says only "test before shipping."

The folders are Agent Skills (each a directory with `SKILL.md` and bundled files), and an enterprise versioning strategy for them covers four areas:

1. **Production:** pin each Skill to a specific version, since requests without `version` run the latest upload from anyone in the workspace. Promotion needs the full evaluation suite, and every update needs a full security review.
2. **Development and testing:** run latest versions to validate changes before promotion.
3. **Rollback plan:** keep the previous version, and revert immediately to the last known-good one if a new version fails evaluations in production.
4. **Integrity verification:** compute checksums of reviewed Skills, verify them at deployment, and sign commits in the Skill repository for provenance.